Before approving a chord-chart helper for a music lesson app, an engineer wants a quick way to see whether the folder, meant to guide Claude, reaches any outside server.

The helper is an Agent Skill, and network access patterns in a Skill (URLs, API endpoints, `fetch`, `curl` or `requests` calls) are rated High concern because they are a potential data exfiltration vector. The enterprise review checklist calls for searching both scripts and instructions for `http`, `requests.get`, `urllib`, `curl` and `fetch`. One way to run that search:

```bash
grep -rnE 'http|requests\.get|urllib|curl|fetch' chord-chart-skill/
```

Running it over the entire directory includes `SKILL.md` and the other markdown files, not only the code. For each external URL that turns up, the engineer then confirms the redirect destination by verifying that it points to an expected domain.